The nightly report at a job board claims that every posting was rewritten successfully, yet recruiters keep finding descriptions that are incomplete. The Ruby code behind the report counts any bulk result from Claude marked as succeeded as finished work.

In the Claude Ruby SDK, a Message Batch result of type `:succeeded` doesn't promise a full answer. Refused replies and cut-off replies carry that type too. The field that separates them is `result.message.stop_reason`, so the job board reads it before publishing anything:

```ruby
client.messages.batches.results_streaming(batch.id).each do |entry|
  result = entry.result
  next unless result.type == :succeeded

  puts "[#{entry.custom_id}] #{result.message.stop_reason}"
end
```

With the stop reason recorded beside each `custom_id`, the report can count complete replies apart from refused or truncated ones, and those postings can be held back for review.